After telling Claude in Slack to remember a rule, such as keeping replies short, you may want proof that the rule was stored. Put the question "what do you remember about this channel?" to Claude in the same channel to confirm it. What you are checking is channel memory, the place where Claude Tag, Claude in a Slack workspace, keeps a channel's standing instructions.